Priya runs an events agency where six planners each brief Claude in their own way, and the results vary from desk to desk. She wants to set the house approach down in one place. Plugins in Cowork, Anthropic's product where the user sets a goal and Claude delivers finished work, address this. A plugin bundles skills, connectors, slash commands, and sub-agents, and it lets Priya tell Claude four things:

- how she likes work done
- which tools and data to pull from
- how to handle critical workflows
- what slash commands to expose

Anthropic says that spelling these out gives a team even better and more consistent outcomes. Priya would decide each of the four for her agency and put the answers into a plugin for her planners.